Ingrid enabled two Claude Code plugins that both handle `.go` files, hoping Claude would combine diagnostics from each. Only one appears to do any work on those files.

Claude Code assigns a single LSP server (a language server providing diagnostics and code navigation) to each file extension. If two enabled servers claim the same extension, the one registered first takes those files, and the other isn't used for them. It makes no difference whether the two servers come from separate plugins or from the same one.

Ingrid can see which server lost out by opening the **Errors** tab in `/plugin`, where a warning in this form names it:

```
LSP server "<name>" is not used for <ext> files
```

The rule concerns enabled servers, so the conflict exists only while both are enabled.